Imagine that a week after a self-hosted Claude Managed Agents restore, a teammate asks about something a client wrote after the backup but before the restore. The restored deployment discarded it, but a copy may still exist if nobody has deleted the leftover database. Deletion there is permanent, which is why it should wait until you're confident the records are unneeded. The leftover database holding those in-between writes is the `_upgraded` database.